**What a GKE manifest for Claude apps gateway has to cover**

Running Claude apps gateway on GKE raises four questions: which identity the pods use, where their secrets appear, how Kubernetes knows they are ready, and how developers reach them. In the Google Cloud example, identity comes from `serviceAccountName: gateway`. Secrets arrive under `/secrets`, mounted by the Secret Manager CSI driver, so `gateway.yaml` can reference `${file:/secrets/jwt-secret}`. Readiness is checked by probing `GET /readyz`. All of this lives in an ordinary Deployment, exposed by a Service, and traffic enters through an internal Ingress whose class is `gce-internal`.